Inference hooks changes the path that requests take in a Claude Enterprise organization. Once the organization turns the feature on, every inference request routes through a signed WebSocket connection to a security server. That server is where the organization's policy check happens: it receives the prompt and returns a verdict of allow or deny. Anthropic announced the feature in beta on August 5, 2026.